**`held_seconds` and the three wait answers (Claude async tools, Python)**

`held_seconds` is the whole number of seconds that a `wait` call stayed unanswered, measured with `time.monotonic()`. It appears in one of the three texts that Anthropic's example sends for a wait call, the one used when a call is still running and no late result came in. Whichever text applies becomes the content of a plain `tool_result` that has no `status` field.

```python
hold_start = time.monotonic()
late_results = take_finished(limit)
held_seconds = int(time.monotonic() - hold_start)

if late_results:
    wait_answer = "A result arrived."
elif running:
    wait_answer = f"No news. The wait ended after {held_seconds} seconds."
else:
    wait_answer = "No call is running."
```